**Choosing the period or project for a Claude Code impact report**

A report on the last 7 days of Claude Code work comes from `/receipts week`, and one on the last 90 days comes from `/receipts quarter`. Any other span is set with a number, so `/receipts 14` gives the last 14 days. Leaving the argument off yields the default of 30 days. When only one project should appear, `/receipts for <project>` limits the report to it:

```
/receipts for myrepo
```

All of these forms belong to the Receipts plugin, which builds its report from the user's own session transcripts.